**Q: I'm adding an example to the Anthropic TypeScript SDK. I figured a short snippet against a mocked backend, with a few debug prints left in, would be enough. Would it?**

It wouldn't meet the definition in CLAUDE.md, the contributor guide in the anthropics/anthropic-sdk-typescript repository. The guide says an example is a runnable program against a real backend. It uses only the public API, it reads credentials and configuration from the environment, and it has no debug output or workarounds. The guide also says when to write one: a new public helper, meaning hand-written public code built on the generated client, usually comes with an example.